**Overall equipment measurement in Claude for Manufacturing: the OEE formulas**

Anthropic's Claude for Manufacturing plugin, a reference implementation that is not actively maintained, contains a skill named daily-production-report. One of that skill's files, `reference/oee.md`, opens by telling Claude to load it before computing anything. It defines OEE as the product of three ratios:

```
OEE = Availability × Performance × Quality
Availability = run time / planned production time
Performance = (ideal cycle time × total count) / run time
Quality = good count / total count
```

Each ratio depends on an input that comes from the plant. Planned production time is configured for each site and is not derived: it is scheduled shift hours less whatever the plant leaves out, such as planned maintenance windows, breaks or scheduled changeovers.

Ideal cycle time is the standard time that the routing gives for the operation. When routing standards are stale or absent, performance cannot be computed. A performance figure over 100% means that the part ran faster than its standard, which usually points to a wrong standard, and the skill has it reported as a finding about that standard.

Total count is good parts plus scrap plus rework, following the plant's own convention. Rework is where the ambiguity lies. A part reworked into conformance was not made right the first time, so first-pass yield does not count it as good.

The reference file describes OEE as the number that everyone in operations knows by heart. It calls 60–70% normal for a plant and 85% world-class. That familiarity raises the cost of an error, because a wrong OEE destroys trust in the entire report. In the file's words, "a supervisor who sees 91% on a bad week stops reading."